**Worked example: a resolved thread, a stubborn check and a blocked merge**

Priya has a GitHub pull request in a repository that uses Claude Approvals, the check that reports who still has to approve. She resolves a review thread, yet the **Claude Approvals** check doesn't pass.

She first reads the `findings` list in the Approvals policy, which names the people who can close a finding by resolving its thread. Priya isn't on the list, and her teammate Marco is. That leaves her two ways to close the finding: push a fix, or ask Marco to resolve the thread.

Suppose that the team would rather add Priya to the list. The steps go in this order:

1. Edit the `findings` key in the policy and merge the change.
2. Wait five minutes after the merge.
3. Reopen the thread if it's still resolved.
4. Have someone on the list resolve it.
5. If the check still doesn't pass, push a fix.

Later the check passes, but GitHub continues to block the merge. Priya reads the rule that GitHub's merge box names, and it asks for a review. This means that GitHub's branch rules require a review that the Approvals policy doesn't. As the author, Priya can't supply it herself, so she asks Marco to approve in a GitHub review.